**Our prospects seem to do most of their research before sales ever hears from them. Is there anything in the Kowalah plugin that looks at what they're finding out there?**

The `buyer-enablement-tools` skill in the Kowalah plugin, listed in the Claude marketplace, is built around that problem. Its description poses two linked questions: what buyers find and use before they talk to the company, and what the company can give those buyers so they can make the case internally. The skill runs a buyer experience audit, which looks at what AI assistants, search, review sites and communities say.